A reporter writing a timeline of AI assistants for a trade newsletter wants to pin down when Anthropic began selling Claude to groups of coworkers, and when iPhone owners first got a dedicated app. She suspects the two happened months apart.

They happened on the same day. On May 1, 2024, Anthropic announced two updates for Claude: a new Team plan and a Claude iOS app. The Team plan gave teams a workspace with increased usage for members and tools for managing users and billing. The iOS app was a free download for all Claude users. Her timeline therefore needs a single entry, dated May 1, 2024, covering both. The announcement was titled "Introducing the Claude Team plan and iOS app."